A fitness chain's developer is estimating what her failing security overview calls cost. Some organizations return 403 and others return 404 from the Security posture endpoint of Anthropic's Compliance API, and she has counted one request for each.

The two statuses differ on this endpoint. Security posture checks the key's scope before the rate limit, so a 403 for a missing scope uses no quota, unlike on other Compliance API endpoints, where it costs one unit. A 404 counts against both the shared limit (600 requests per minute per parent organization) and the endpoint's own lower limit in these cases:

- Security posture isn't available to the requested organization.
- The Security posture page has been turned off for that organization.
- The endpoint doesn't serve that organization.

Her estimate should charge those 404s to both limits and the scope 403s to neither.